Routine connect token replacement for a Claude Enterprise MCP tunnel moves each install to a new token and then revokes the old one. It is not the procedure for a token that has leaked. A leaked connect token calls for the separate procedure for responding to a leaked credential. That rule also covers research preview tunnels in claude.ai, with no exception for their preview status.